**Q: Top-level `system` field or a system-role message: how do I choose between them in the Claude Messages API?**

Decide by when the instruction should begin to apply. A rule that holds from the first turn, such as the tone for a whole support chat, belongs in the top-level `system` field. The Ruby SDK names that field `system_`, and the C# and Go SDKs name it `System`.

A rule that should start partway through the conversation goes in `messages` as an entry with `"role": "system"`, placed right after a user turn. That second option works on supported models only, so confirm that your model is one of them before relying on it.